checking-before-answering, a skill in the Dazzer plugin for Claude, describes how Dazzer answers from what is recorded in its memory, a memory that a person and their team's AI tools read from and save to. The listing names three kinds of answer: one live answer per question, the whole picture for a topic, and the record for a name. The skill covers anchoring each claim in a returned record.